**Why a skills-only plugin may not be `contained`**

A plugin version that holds nothing but skills and commands can still run code on a member's machine. Before Claude Code sends a skill's or command's text to Claude, it can run a shell command written below the frontmatter, and it does so where the session runs, possibly the member's own computer. Even text that becomes a command only after an argument or plugin option is applied is counted. For this reason the Claude Enterprise Plugins API classifies such a version, when it is not `remote`, with the `reach` value `privileged`.